An administrator who wants to see who belongs to a Claude Enterprise organization can get this JSON from the Admin API, with the most recently added people at the top:

```json
{
  "data": [
    {
      "type": "user",
      "id": "user_01AbCdEfGhIjKlMnOpQrSt",
      "email": "jane@example.com",
      "name": "Jane Smith",
      "role": "user",
      "added_at": "2026-06-12T09:14:03Z"
    }
  ],
  "has_more": false,
  "first_id": "user_01AbCdEfGhIjKlMnOpQrSt",
  "last_id": "user_01AbCdEfGhIjKlMnOpQrSt"
}
```

From Python, create a client with `anthropic.Anthropic()`, call `client.organization.users.list(limit=20)` and loop over the result. Each member's ID, address and role are then readable as `user.id`, `user.email` and `user.role`.